**Q: I figured a course named "Building with the Claude API" wouldn't touch Claude Code at all. I'd love a walkthrough of setting it up, so should I skip this one?**

Claude Code is part of that Claude Academy course. The module titled "Anthropic apps - Claude Code and computer use" begins with a lesson named Anthropic apps, and its next lesson, Claude Code setup, addresses the setup you're asking about. Claude Code in action follows, and the module ends with Enhancements with MCP servers, where MCP means Model Context Protocol. This module is placed directly after the course's Model Context Protocol module and before Agents and workflows.